Claude Opus 4.8 has a context window of 1M tokens and a maximum output of 128K tokens. The 128K figure is the limit for the synchronous Messages API. For input, the model takes both text and images, and what it returns is text. These specifications belong to the model with the Claude API ID `claude-opus-4-8`.